**I'm writing a typed model for Claude API responses. Which fields does a citation on a plain text document carry, and is the end index inclusive?**

A plain text citation has the type `char_location`:

```json
{
  "type": "char_location",
  "cited_text": "The exact text being cited",
  "document_index": 0,
  "document_title": "Document Title",
  "start_char_index": 0,
  "end_char_index": 50
}
```

The end is exclusive. `start_char_index` counts from 0 and `end_char_index` points just past the last cited character, so this example covers characters 0 through 49. `document_index` identifies the document, counted from 0 across all document blocks in the request, and `document_title` gives its title. `cited_text` holds the exact passage and does not count toward your output tokens.